**Q: RNA preprocessing in `analyze_multiome`: what happens, in order?**

There are four steps. `analyze_multiome` is the end-to-end function in the MultiVI reference of the scvi-tools skill, shipped in the bio-research plugin (anthropics/knowledge-work-plugins). For the RNA AnnData object it first removes genes detected in fewer than three cells, then saves the counts in a layer named `counts`:

```python
sc.pp.filter_genes(adata_rna, min_cells=3)
adata_rna.layers["counts"] = adata_rna.X.copy()
```

Third, it selects highly variable genes (HVGs) with `sc.pp.highly_variable_genes`. The number comes from the `n_top_genes` parameter, which defaults to 4,000. Last, it subsets the data to the selected genes:

```python
adata_rna = adata_rna[:, adata_rna.var['highly_variable']].copy()
```

Here `sc` is scanpy. The reduced object becomes the `"rna"` modality that MultiVI trains on.